**Q: I have a URL and want Claude to summarize the page as JSON. How does the cookbook example get the article text in?**

The article summarization example in the April 2024 Claude Cookbook recipe on JSON extraction with tool use fetches the page in Python before calling Claude. It downloads the HTML with `requests`, parses it with BeautifulSoup and joins the paragraph text into one string:

```python
import requests
from bs4 import BeautifulSoup

url = "https://www.anthropic.com/news/third-party-testing"
response = requests.get(url, timeout=30)
soup = BeautifulSoup(response.text, "html.parser")
article = " ".join([p.text for p in soup.find_all("p")])
```

`soup.find_all("p")` collects the paragraph elements, and their text is joined with single spaces. The resulting `article` string goes into the prompt between `<article>` tags, followed by an instruction to use the `print_summary` tool.